**Why is the timestamp empty on an event I sent to a Managed Agents session?**

*In the Python SDK, my `user.message` shows `processed_at` as `None`. Did the send fail?*

An empty value there means the event is still queued behind earlier events. In Claude Managed Agents (beta), each event in a session's history has a `processed_at` timestamp, and it gets set when the event finishes processing.

The spelling and the empty value depend on the SDK language. Java and PHP name the field `processedAt`, while C# and Go use `ProcessedAt`. While your event is queued, the value is `null` in general, `None` in Python and Rust, `nil` in Ruby, `Optional.empty()` in Java, and `time.Time{}` in Go.